**One trace from your C# code down to the Claude API**

To follow a unit of work, say a report-building step, from application code through to the Claude API in a single OpenTelemetry trace, open a span for that step and make the Anthropic C# SDK call while it is still open. The outcome is a three-level hierarchy. Your span is outermost, the SDK span lies within it, and the API span lies within the SDK span.